**Release status of MCP tunnels on Claude Platform**

MCP tunnels on Claude Platform connect a workspace to private Model Context Protocol (MCP) servers that run inside an organization's own network. The feature is in research preview, and that status is the same on every supported model. Choosing `claude-opus-5-6`, `claude-sonnet-5-5` or `claude-haiku-4-5-20251001` makes no difference, because none of them offers tunnels at a more mature stage. As a research preview, tunnels are provided "as-is", with no uptime, support or continuity commitment from Anthropic.